**Identifying whose workspace role to change**

A role change in the Claude API has to say which workspace and which user it concerns, and both answers go in the URL path as strings. The Workspace's ID follows `/workspaces/`, and the User's ID follows `/members/`. On the Update Workspace Member endpoint, these two path parameters are named `workspace_id` and `user_id`.

```
https://api.anthropic.com/v1/organizations/workspaces/$WORKSPACE_ID/members/$USER_ID
```